**Side by side: the AWS console and the AWS CLI for a Claude CMEK key**

Either AWS tool can create the KMS key that Claude Platform or Claude Enterprise uses as a customer-managed encryption key (CMEK). Both start from a finished CMEK key policy, the JSON document that gives your AWS account `kms:*` and lets Anthropic's IAM role encrypt, decrypt and describe the key. Both end with a key ARN for whoever adds the key in Claude.

*Region.* In the console you switch to the desired region before clicking **Create key** under **Customer managed keys**. In the CLI you pass `--region`. The choice is open among AWS commercial regions, with `us-east-2` offering the lowest latency.

*Key properties.* The console wizard needs four selections confirmed: a Symmetric key type, Encrypt and decrypt as the usage, KMS as the key material origin, and a Single-Region key. It then takes an alias such as `anthropic-cmek`. The CLI command states the usage as `ENCRYPT_DECRYPT` and supplies a description.

*Policy.* The wizard's screens for administrators, users and **Other AWS accounts** are left blank, because the policy covers admin control and access. At **Edit key policy** the whole text is overwritten with the CMEK policy. With the CLI, the policy is saved as `key-policy.json` and referenced by file:

```bash
aws kms create-key \
  --region <REGION> \
  --description "Anthropic CMEK" \
  --key-usage ENCRYPT_DECRYPT \
  --policy file://key-policy.json
```

*ARN.* Console users open the new key and copy its ARN from there. CLI users read it from `KeyMetadata.Arn` in the command's output.